**Andrew Lee of Tasklet on Claude: annotated quotations**

Andrew Lee is CEO of Tasklet, a startup whose cloud agents automate business tasks. These remarks come from Anthropic's case study of the company, published when Tasklet's product ran on Claude Sonnet 4.6 and Claude Opus 4.6.

**On iteration**

> "For tasks where it's not just one question and one response, but where you need to call a tool, think, and iterate, the other models get off track after a few iterations. Claude can just iterate a lot longer at a high quality level."

Behind this judgment were years of production experience with every major model family. The team's finding was that most models do well on single-turn questions, and that the gap opens when a task requires iteration.

**On unattended operation**

> "Safety and reliability matter a lot when agents are running autonomously without human oversight."

Tasklet's team reported that Claude was particularly reliable when running unattended, and that it took careful, considered actions when it was uncertain.

**On building the product**

> "It's amazing what we can do with five engineers and Claude Code."

All of Tasklet's internal development used Claude Code. The five engineers shipped production code 4+ times per day and had put out a major architectural release about every three weeks since launch.

**On what comes next**

> "2025 was the year of coding agents. We think 2026 will be the year of general purpose knowledge work agents."

The first sentence is Lee's reading of 2025, and the second is his forecast.